Claude API spans, the OpenTelemetry spans for the API side of a request, can be connected to an application's own traces. With the Anthropic TypeScript SDK, the method is to make the SDK call from inside a span that the application itself has started. The resulting trace has three levels: the application's span is outermost, the SDK span sits inside it, and the API span sits inside the SDK span.